**`review-responses/`: ownership, permissions, and encryption**

`review-responses/` belongs to your team in a customer-owned Amazon S3 bucket for Enterprise Frontier Safeguards (EFS, in beta). No Anthropic role can write, change, or delete the files there. A user who writes responses needs the read permissions for Transcripts and Safety Cases plus two more: `s3:PutObject` on `review-responses/*` and `kms:GenerateDataKey` on the bucket's key. Use the bucket's default encryption for each response, because Anthropic can't read one that is under another KMS key.